A newsroom team runs a nightly digest on Claude Managed Agents. Their script creates an agent, captures its ID, creates an environment, and pastes both IDs into a deployment template.

With `ant apply` (Anthropic CLI, `ant` 2.18.0 or later), the pasting is unnecessary. Resource files reference each other by path, relative to the file that names the reference:

```markdown
---
# deployments/nightly.md
agent: ../agents/summarizer.md
environment_id: ../environments/cloud.yaml
---
```

These are just the reference lines of the deployment's frontmatter. An agent points at a skill directory in the same way, with `skills: [../skills/pr-summary]`.

`ant apply` also applies whatever the passed files reference, working in dependency order and filling in the IDs. Running `ant apply deployments/nightly.md` therefore covers the agent, the environment and any skill the agent references, even though only the deployment was named.